**The 15,000-token limit on Claude Code subagent descriptions**

The 15,000-token limit applies to the combined `description` fields of your Claude Code subagents, not counting the built-in ones. When the total passes that figure, Claude Code shows a warning at startup. The warning doesn't disable anything, since every subagent still loads. Descriptions take up context, so keep them brief and move detail into each subagent's system prompt, which loads only when that subagent runs.